The `failed` result that ends a running async tool call on the Claude Messages API doesn't always need its own request. If the application has stopped work on the conversation, storing the result in `messages` is enough, and it takes effect the next time the conversation is sent. If the conversation continues and just one call is being ended, the application sends the `failed` result in its next request. An async call is one answered earlier with `status: "running"`.